An operations engineer uploaded a plugin to Claude a few minutes ago and wants to get it to the on-call team before the evening. His organization runs a security scan on plugins. On the plugin's page, **Share** only copies a link and gives him no way to add people.

In the Claude apps, a plugin that hasn't passed the organization's security scan can't be shared with specific people. This covers three situations: the scan is still running, the scan has blocked the plugin, or the scan can't finish. In any of them **Share** is either missing or limited to copying a link, even though he uploaded the plugin himself on a Team or Enterprise plan. Since his upload is recent, the scan may still be running, and he can't add his teammates until the plugin passes.